**Q: Do skill versions have their own calls in the Anthropic Rust SDK? I assumed the params would be called something like `SkillVersionCreateParams`.**

They do have their own calls, under `client.skills().versions()`, but the params structs start with `Version`. Only the response types carry the `SkillVersion` name:

- `create(VersionCreateParams)` sends `POST /v1/skills/{skill_id}/versions` and returns `SkillVersion`.
- `retrieve(VersionRetrieveParams)` sends `GET /v1/skills/{skill_id}/versions/{version}` and returns `SkillVersion`.
- `list(VersionListParams)` sends `GET /v1/skills/{skill_id}/versions` and returns `Page<SkillVersion>`.
- `delete(VersionDeleteParams)` sends `DELETE /v1/skills/{skill_id}/versions/{version}` and returns `DeletedSkillVersion`.

Each path includes the parent `{skill_id}`, and retrieve and delete add `{version}`.